**Q: We're a 40-person pentest firm. Which Cyber Verification Program tier covers exploit development, and will our whole team fit?**

Red Team Access is the tier to look at. Within Anthropic's Cyber Verification Program (CVP), which reduces interruptions from Claude's cyber safeguards for verified security professionals, Red Team Access covers authorized penetration testing, red teaming, adversary emulation, offensive tool development, and exploit development. It is intended for penetration testing firms and in-house red teams whose core work is offensive. Only organizations can apply, and the eligible plans are Enterprise and API. The cap is 75 approved users, so 40 people fit. By default CVP is allowed only for internal use, so security work for your customers needs a separate approval after you are approved for internal use.